**Q: I went through the Connection keys for Claude Desktop on 3P expecting Microsoft 365 sign-in options there and found none. Do they exist?**

They do, but they are filed under Connectors, not Connection. Claude Desktop on 3P (third-party deployments) has two managed-configuration keys for Microsoft 365 sign-in. `microsoftAuthBroker` appears in the app as "Microsoft 365 native sign-in broker", and `microsoftAuthDefaultAccount` appears as "Microsoft 365 sign-in with the Windows account". Both also work with the Admin Console. Under the general rule for these keys, they can be set in an MDM profile or the local configuration file, or returned from a bootstrap server, unless a label on the key's entry says otherwise.